**My mod's message bubbles and fonts never show in the Code tab. How do I tell whether Claude Code rejected them?**

Catch the error from `$.theme.set` and write it to the transcript. In a Claude Code mod, where `style` is your message style object for the Desktop app's Code tab, that looks like this:

```javascript
on('session.start', async ($, e, next) => {
  try {
    await $.theme.set({ style })
  } catch (error) {
    $.ui.log(error.message)
  }
  return next(e)
})
```

An error that includes `theme.set does not know the attribute "style"` means you need to update Claude Code in the app that shows the error, because `style` requires v2.1.329 or later. An error that names a property, such as `style.Text.fontSize is a number of points, 11 to 28`, means that property's value has to change. A rejected call is one of several possible causes.